**Endor Labs Agent Kit: security scanning inside Claude Code**

The Endor Labs Agent Kit is a plugin for Claude Code. It appears in the Claude plugin marketplace under the identifier "ai-plugins", and its description also calls it Endor Labs AI Plugins. The listing summarizes its contents in one line: "Endor Labs workflow agents and setup for Claude Code."

The purpose that the listing gives for the plugin is to bring application security scanning directly into the development workflow. According to that description, a developer who has it installed can scan, prioritize, and fix security risks across the software supply chain while remaining in the coding environment.

At the center of the plugin is `endorctl`, the Endor Labs CLI (command-line interface). Three jobs involved in getting this tool ready are automated by the plugin:

- installing `endorctl`,
- authenticating it with Endor Labs,
- configuring it.

Platform coverage spans three operating systems. On macOS the plugin supports both Intel and ARM machines, and it also supports Linux and Windows.

Authentication can take either of two routes. One is browser-based OAuth, in which sign-in happens through a web browser. The other uses API key credentials. The plugin handles both methods, so neither one is the only way to connect `endorctl` to Endor Labs.